**Q: How do I stop Claude Code from launching subagents? Ideally I'd like to know how to block all of them, and also how to block just one.**

Both are done with deny rules on the Agent tool, the tool Claude uses to start subagents. To stop Claude from using it for built-in subagents and for your custom ones, add the tool name `Agent` to the `permissions.deny` array:

```json
{
  "permissions": {
    "deny": ["Agent"]
  }
}
```

That rule covers your own subagents too, so it's broader than turning off the built-ins. To block only one built-in subagent, leave the bare `Agent` entry out and add a deny rule for that specific subagent instead.